To help developers, startups, and enterprises build more reliably at scale, Anthropic increased two kinds of limits: Claude Code rate limits were doubled, and API limits for Claude Opus were raised. Both increases had taken effect by May 12, 2026, the date of Anthropic's conference recap. The announcement was made in San Francisco at Code w/ Claude SF 2026, the company's annual developer conference.